A freelance developer has an endpoint that receives notifications about transcription jobs. He needs to check each incoming request against the signature it carries, and he is unsure what string to sign and in what format.

The Zoom Scribe batch example in the partner-built Zoom plugin for Claude, in anthropics/knowledge-work-plugins, gives a JavaScript pattern:

```js
import crypto from 'crypto';

function verifyZoomWebhook(rawBody, timestamp, signature, secret) {
  const message = `v0:${timestamp}:${rawBody}`;
  const expected = `sha256=${crypto.createHmac('sha256', secret).update(message).digest('hex')}`;
  return crypto.timingSafeEqual(Buffer.from(signature), Buffer.from(expected));
}
```

The message is `v0:`, then the timestamp, a colon and the raw request body. The function computes an HMAC-SHA256 of that message, keyed with the secret, through `crypto.createHmac('sha256', secret)`. The expected signature is the text `sha256=` followed by the hex digest. His handler therefore passes in the raw body, since that is what the message is built from.